**Q:** I just want a general once-over before I commit, checked against our project's own rules. Which PR Review Toolkit agent does that?

**A:** Ask for `code-reviewer`, the agent in Anthropic's PR Review Toolkit plugin that performs general code review against project guidelines. It checks compliance with `CLAUDE.md`, and it also looks for style violations, bugs and code quality issues. The agent is meant for use after writing or modifying code, before committing changes, and before creating pull requests, so a pre-commit check is one of its intended uses. These are the trigger phrases that the README offers as examples:

```
"Review my recent changes"
"Check if everything looks good"
"Review this code before I commit"
```